Two contributors disagree about how an experimental extension should nest related tools on a Model Context Protocol (MCP) server. One of them suggests asking a single senior person to pick a winner so they can move on.

In the MCP Progressive Disclosure Working Group, which studies ways to organize tools, resources, prompts and tasks beyond the protocol's flat lists, that shortcut does not match the charter. Technical design decisions within the group's scope are made by WG consensus. The WG Leads decide some things alone, such as scheduling and proposal priority, but technical design is not among them. The two contributors should bring both designs to the group and work toward agreement among its members. If the design later turns into a change to the MCP specification, further approval from a Core Maintainer is required on top of that consensus.